`chatClient.getReceivers()` in the Zoom Video SDK for Web returns the users a participant can send chat messages to. The Zoom plugin's chat guide in anthropics/knowledge-work-plugins says to refresh this list when participants join or leave. Its React `Chat` component calls the method again from a single handler bound to the `user-added` and `user-removed` events.

```typescript
const handleUserChange = () => {
  setReceivers(chatClient.getReceivers());
};

client.on('user-added', handleUserChange);
client.on('user-removed', handleUserChange);
```